**Q: What keeps a team's AI agent from going stale as our work changes?**

The context that your team shares with it. Claude Academy's course Building Effective Human-Agent Teams says that shared context is what keeps a multiplayer agent current. A multiplayer agent is one that operates as itself rather than as an extension of a single user, and shared context is one of its three key capabilities, together with shared memory and its own identity and credentials. The course's "Tool or teammate?" exercise probes this capability by asking whether an AI tool can read what the team writes in shared spaces or only what someone pastes in. It also offers a related reflection question: which recent decision was made out loud and never written down?